**Building one request with both kinds of search result**

*How do I lay out a Python SDK call to the Claude Messages API with a pre-fetched search result and a tool-returned one?*

Pass your search tool in `tools` and send three messages: the user's `search_result` block with a question, the assistant's `tool_use` block, and a user `tool_result` whose `tool_use_id` matches that block's `id`. Both results enable citations. Here `client` is an `Anthropic()` instance and the model is `claude-opus-5-6`.

```python
from anthropic.types import (
    SearchResultBlockParam, TextBlockParam, ToolResultBlockParam, ToolUseBlockParam,
)

knowledge_base_tool = {
    "name": "search_knowledge_base",
    "description": "Search the company knowledge base for information",
    "input_schema": {
        "type": "object",
        "properties": {"query": {"type": "string", "description": "The search query"}},
        "required": ["query"],
    },
}

response = client.messages.create(
    model="claude-opus-5-6",
    max_tokens=1024,
    tools=[knowledge_base_tool],
    messages=[
        {"role": "user", "content": [
            SearchResultBlockParam(
                type="search_result",
                source="https://docs.company.com/overview",
                title="Product Overview",
                content=[TextBlockParam(type="text", text="Acme Dashboard is a monitoring tool for distributed systems.")],
                citations={"enabled": True},
            ),
            TextBlockParam(type="text", text="What does Acme Dashboard do, and what plans is it available on?"),
        ]},
        {"role": "assistant", "content": [
            ToolUseBlockParam(
                type="tool_use",
                id="toolu_01A09q90qw90lq917835lq9",
                name="search_knowledge_base",
                input={"query": "Acme Dashboard pricing plans"},
            ),
        ]},
        {"role": "user", "content": [
            ToolResultBlockParam(
                type="tool_result",
                tool_use_id="toolu_01A09q90qw90lq917835lq9",
                content=[SearchResultBlockParam(
                    type="search_result",
                    source="https://docs.company.com/pricing",
                    title="Pricing Plans",
                    content=[TextBlockParam(type="text", text="Acme Dashboard is available on the Starter plan at $10 per user per month.")],
                    citations={"enabled": True},
                )],
            ),
        ]},
    ],
)
```